Picture an eval hill-climbing job for a Claude app that runs several rounds on a CI runner, which is then torn down. Scores, transcripts and patches stored only on that runner go with it. A remote session carries the same risk. The safeguard in the `/claude-api hillclimb` workflow is a second copy: whenever the environment is short-lived, send each round's output to storage that survives it. The thing to copy is the round's `vN/` directory, where N is the round number.